**Q: Can the Claude sidebar in Google Docs dig through the rest of my Drive, or export my doc to PDF when it's done?**

Mostly no. Claude for Google Workspace (beta, in Docs, Sheets, and Slides) is designed to see and work on only the file it is opened in, plus any connectors you turn on.

Spreadsheets are the exception. If you or your admin grants the Sheets permission for native Google charts, Claude can create spreadsheets and can read, change and delete any spreadsheet you can open. That applies from all three apps, including Docs.

Claude can't open, create, or copy other kinds of files in Drive, and it can't export the file as a PDF or download. To use outside content, paste it into the chat or attach a file.